**Anthropic Connectors Directory FAQ: current location**

The Anthropic Connectors Directory FAQ is a set of frequently asked questions about Anthropic's Connectors Directory. It used to be published as an article in the Claude Help Center at support.claude.com, and it has since moved to the Claude developer docs. The Help Center article at the old address no longer holds the questions and answers. It carries a short notice about the move, a link to the FAQ in the Claude developer docs, and a second link to a Partnership FAQ.